Getting Claude linked to the Monta API, and confirming that the link works, is the first step in using Monta's EV charging plugin from the Claude marketplace. The same help applies to a user who has just installed the plugin, has typed `/monta:setup`, wants to know how to obtain Monta API credentials, or finds Monta tools missing. The Monta plugin's `setup` skill covers these cases.